**`/rest/api/3/issue/{keyOrId}/comment` in Jira Cloud**

A `GET` on `/rest/api/3/issue/{keyOrId}/comment` lists an issue's comments in pages under `.comments`, accepting `orderBy` (`created` or `-created`) and `expand=renderedBody`. A `POST` to that path adds a comment whose `body` is Atlassian Document Format (ADF), Jira's JSON text format:

```
{"body":<ADF>, "visibility":{"type":"role","value":"Developers"}}
```

The jira-api skill in Anthropic's claude-tag-plugins repository also lists `GET/PUT/DELETE /rest/api/3/issue/{keyOrId}/comment/{id}` for a single comment and `POST /rest/api/3/comment/list`, with body `{"ids":[...]}`, for bulk fetching by ID.